When a workload obtains a federated token on Claude Platform, that token acts as an identity that belongs to no person. The Admin API can provision such an identity, with `developer` as the value of `organization_role`, for a caller holding an `org:admin` token. The Python SDK call is:

```python
client = anthropic.Anthropic()

client.organization.service_accounts.create(
    name="inference-worker", organization_role="developer"
)
```

What results is a Workload Identity Federation service account, recognizable by the `svac_` prefix on its ID.